Midway through a rebrand, a hotel group's IT lead wants Claude to stop applying the old colors and fonts to new work, without losing what staff have saved.

In Claude Desktop on 3P (third-party mode), she sets the boolean key `artifactsDesignSystemsEnabled` ("Allow design systems", since version 19.9903.0) to `false`. A design system is a captured set of colors, fonts, and components that Claude applies to new decks and designs. With the key off, users cannot add or pick one, and neither the organization's default nor a user's own applies. Nothing is deleted. One exception matters to her: a conversation keeps the design system that it already uses.

Removing the key from the configuration is not the same as turning it off. While it is unset, any plugin listed in `artifactsDesignSystemPlugins` stays available.